`default_role`, `issuer_url`, the secret manager address, and the server API key can each block startup of self-hosted Claude Managed Agents 0.20.0 when you upgrade from 0.17.0 or earlier. The release doesn't start in these cases:

- `admin` goes to everyone through `default_role` or a group pattern such as `*`. Grant it only to named groups; callers with a lower role see only what they created.
- `issuer_url` or a secret manager address, including variables such as `AWS_ENDPOINT_URL`, begins with `http://`. Move to HTTPS.
- The key is still the publicly known sample, `<pick-a-strong-server-api-key>`. Replace it.